**`stream` vs `list` on session events?**

*Rust SDK shows both for Claude Managed Agents. Difference? Pick one?*

They cover different stretches of time, and both hang off the same beta resource:

```rust
let events = client.beta().sessions().events();
let mut stream = events.stream(&session.id).await?;
```

`stream(&session.id)` looks forward: it delivers only the events that come after it is opened, which is why you open it before sending a user message. `events.list(&session.id).auto_pager()` looks back: it reads the session's event history.

You need the pair when a stream ends or fails before the turn is over. A lossless reconnect opens the stream again for what comes next, reads the history for what happened in the gap, and skips the event IDs that were already handled.